Checking a `model` value before adding Skills to a Claude API request means finding it in this set. The Haiku choices are `claude-haiku-5-5` and `claude-haiku-4-5-20251001`. Sonnet offers `claude-sonnet-5-6`, `claude-sonnet-5-5`, `claude-sonnet-5`, and `claude-sonnet-4-6`. Opus has `claude-opus-5-6`, `claude-opus-5-5`, `claude-opus-5`, `claude-opus-4-8`, `claude-opus-4-7`, `claude-opus-4-6`, and `claude-opus-4-5-20251101`. Mythos includes `claude-mythos-5-2`, `claude-mythos-5-1`, `claude-mythos-5`, and `claude-mythos-preview`, and Fable includes `claude-fable-5-2`, `claude-fable-5-1`, and `claude-fable-5`. All 20 support Agent Skills, the folders of instructions, scripts, and resources that extend Claude.